Every call from a greeting-card verse generator started failing with a 400 error the moment its model became `claude-fable-5`. The request did two old things. It began Claude's reply with the words "Dear friend," so that each verse opened the same way, and it fixed how many tokens reasoning could use:

```
thinking: {type: "enabled", budget_tokens: N}
```

The first habit is called assistant prefill, and the second is a manual extended thinking budget. At their June 9, 2026 launch, Claude Fable 5 and Claude Mythos 5 supported neither one, and both returned a 400 error. Removing only one leaves the request broken.

The developer should delete the prefilled assistant text and drop the manual budget. Adaptive thinking was the only thinking mode on these two models, and it was always on. The wish for a "Dear friend," opening can be stated in the prompt instead.